**Q: We keep forgetting to rotate the admin key that our Claude cost exporter uses. Can the platform force it, or can we skip the key entirely?**

In a Claude Console organization, both are possible. To force rotation, set a key expiration when you create the Console Admin API key. Give the exporter a key of its own, keep it in a secrets manager, and rotate it regularly.

To skip the key, set up a Workload Identity Federation rule with the `org:admin` scope. The exporter then receives short-lived tokens for calling the beta Usage and Cost Analytics API, and no long-lived key exists to leak. When you move to tokens with the Anthropic SDK or the `ant` CLI, set `ANTHROPIC_AUTH_TOKEN` and unset `ANTHROPIC_API_KEY`, since the key wins if both are set.